Checking only the HTTP status will not reveal a failed web fetch on Claude Platform. A Messages API request whose web fetch tool call goes wrong still returns 200, and the turn carries on after Claude receives the error as the tool's result. To detect the failure, look through the response body for `web_fetch_tool_result` blocks and read the `type` of their `content`. A failed fetch looks like `{"type": "web_fetch_tool_result_error", "error_code": "url_not_accessible"}`, so the marker to test for is `web_fetch_tool_result_error`.